To save money, a crossword-hint service on the Claude API lets the model reason lightly on easy clues and deeply on cryptic ones, deciding request by request within a solver's session. Cache reads drop whenever the setting flips, and the drop grew after the team tried a different model.

Changing `thinking` or `effort` has a prompt-cache cost that is partly model-specific. The messages cache, which holds the conversation history, is always invalidated. On models that render the thinking configuration ahead of tools and system, the tools and system caches are invalidated too. The same code can therefore lose more cache on one model than on another.

Pinning the settings per route avoids the loss. The service can run a quick-hints route and a cryptic route, each with constant `thinking` and `effort` values, and stop varying them between requests.